A nightly report generator quits as soon as its agent session reports any trouble, and the team wakes up to a job marked failed without knowing how the session ended. The Rust code breaks out of its read loop on the error event from Claude Managed Agents.

A `SessionError` event is something to log while the loop continues. If the session gives up, an idle or terminated event follows, so those events decide when to exit. With the Rust SDK's beta stream, print `event.error` and keep reading:

```rust
use anthropic::types::beta::sessions::events::BetaManagedAgentsStreamSessionEvents as Event;

while let Some(event) = stream.try_next().await? {
    match event {
        Event::SessionError(event) => eprintln!("Session error: {:?}", event.error),
        Event::SessionStatusIdle(idle) if idle.stop_reason.kind() != "requires_action" => break,
        Event::SessionStatusTerminated(_) => break,
        _ => {} // messages and tool calls
    }
}
```

A failure of `try_next()` is a separate case: reopen the stream, read history with `events.list(&session.id).auto_pager()`, and skip event IDs already handled.